`"summarized"` is the value of `thinking.display` that gets readable thinking summaries from Claude Fable 5.2 in the Messages API. Set it when migrating from Claude Opus 4.8 if the application wants a summary of the model's reasoning. The migration also calls for a check of any code that parses the `thinking` field: that code should treat the field as display text only, meaning text to show and not data for program logic.